**Our security team was approved for Claude Mythos 5, and my manager wants Anthropic's published safety material for it before we roll it out. A colleague forwarded a document with "Fable 5" in the name. Did they send the wrong thing?**

Most likely it is the right one. Anthropic covers Claude Fable 5 and Claude Mythos 5 in a single system card, a document that reports the safety evaluations and deployment decisions for both models. Check that the address your colleague sent matches this one:

https://www.anthropic.com/claude-fable-5-mythos-5-system-card

The pairing follows from how the models relate. Claude Mythos 5 (`claude-mythos-5`) is the same model as Claude Fable 5, with the same specifications and pricing, and it is available only to organizations verified through Anthropic's verification programs, such as the Cyber Verification Program.